HubSpot Lists (v3) group contacts, companies and other records for marketing segmentation. `POST /crm/v3/lists/search` finds lists by name, and `GET /crm/v3/lists/{listId}/memberships` returns the record IDs in a list. Two `PUT` endpoints add and remove members, each taking an array of record IDs. The HubSpot plugin's API reference in `anthropics/claude-tag-plugins` limits those two to MANUAL and SNAPSHOT lists; they do not apply to DYNAMIC lists.

```
POST /crm/v3/lists/search
Body: {query, offset, count}
GET  /crm/v3/lists/{listId}/memberships
PUT  /crm/v3/lists/{listId}/memberships/add
PUT  /crm/v3/lists/{listId}/memberships/remove
Body: [recordId, ...]
```